**Leaving a Claude Code background session while a side question runs**

After asking a `/btw` side question in a background session you're attached to, you can step out to agent view without losing it. Claude Code lets the question continue, and when you attach again the overlay comes back with the question or with its answer. The key that detaches from the open overlay is `Left`. It works this way in v2.1.257 and later, and earlier versions did not detach on that key from the overlay.